**Turning unattended upgrades back on after leaving the offline package**

Unattended upgrades for Claude Desktop stay off on a Linux device that moves from the offline package of Claude Desktop on third-party (3P) to the standard one, because the offline package disabled them. The result to check for is the file `/etc/apt/apt.conf.d/50claude-desktop`. To get there, take `CLAUDE_DESKTOP_ADD_REPO` out of `/etc/default/claude-desktop` if you set it there. Then clear your repository entry and let the package generate its own entry and upgrade setting:

```bash
sudo rm -f /etc/apt/sources.list.d/claude-desktop.list /etc/apt/sources.list.d/claude-desktop.sources /etc/apt/sources.list.d/claude-desktop-updates.sources && sudo dpkg-reconfigure claude-desktop
```